The smb-onboard skill's website research, part of Anthropic's Small Business plugin, collects the words a business uses to describe its own work. Those words feed `shared/voice-profile.md` directly. The skill's reference explains why: text on the owner's site is real copy in the owner's own hand, and it is available even before any email has been read.